"Low latency voice assistant with ElevenLabs" is a Claude Cookbook notebook, published on November 24, 2025, that builds a voice assistant in Python from three stages. ElevenLabs speech-to-text first turns the user's audio into a transcript. Claude then reads that transcript and writes a reply. ElevenLabs text-to-speech finally converts the reply into spoken audio. To keep latency low, the notebook uses Claude's streaming API, which delivers the reply's first tokens before the whole reply is finished, and it measures the performance gain that streaming brings.